An exact string match can reject a Claude output when the model is Claude Mythos Preview or has a version number of 5.5 or lower, such as Claude Fable 5.2. Those models might write `"Conversation Topic 3"` for a listed value of `"Conversation topic 3"`. Ignoring case in the comparison handles this, and the schema's allowed values should be distinguishable by more than their capitalization. This is the recommended handling of `enum` values in structured outputs on these earlier models.